**Q: What is a model like Claude actually learning in its very first training stage? Is it fed labeled questions and answers?**

That first stage is called pretraining, and it uses a large corpus of unlabeled text. The model underlying Claude is an autoregressive language model, and models of that kind are pretrained on a prediction task: given the preceding text in a document, predict the next word. So the objective at this stage is continuing text, and the resulting model is not inherently good at answering questions. Fine-tuning and RLHF (reinforcement learning from human feedback) are then used to refine the pretrained model for a wide range of tasks.